An orchestrator is a Claude model that delegates parts of a job to subagents. For work larger than one context window, Anthropic measured it with subagents on the next model down, and the cost was about a third lower than the orchestrator's model alone at its default effort. No measurable quality loss appeared on that work, and up to 25 subagents ran at a time. Routine work is a separate case: the saving should not be assumed there, so measure first.